The Ex Parte connector brings Ex Parte research on U.S. patent litigation into Claude and is used with an Ex Parte Enterprise account. Its marketplace listing sets conditions on that use. MCP must be enabled for the account. Record permissions apply, and so does document availability, which means both limit what a user can reach through the connector.